**Stages of an early access period: Harvey and Lovable with Claude Opus 4.6**

Anthropic's article "Behind the model launch: What customers discovered testing Claude Opus 4.6 early" follows Harvey, bolt.new, Shopify and Lovable through their pre-launch testing. This timeline traces two of those companies.

**Stage 1: Getting ready.** At Lovable, the team that manages models and evals started running benchmarks immediately, while engineers booked time to build with the model. Harvey's research team prepared to run Claude Opus 4.6 through BigLaw Bench, its benchmark for real-world legal work.

**Stage 2: Results come in.** Claude Opus 4.6 scored 90.2% on BigLaw Bench, and 40% of tasks received perfect scores. It was the first Anthropic model to break 90% on that benchmark. Lovable's testing ran on two tracks. Design benchmarks and complex task evals supplied the structured picture, and "vibe checks," in which engineers build apps with the new model, showed by feel where it was stronger and where it broke.

**Stage 3: Early access wraps up.** Fabian Hedin, co-founder of Lovable, gave his verdict: "Claude Opus 4.6 is an uplift in design quality." He said the model is more autonomous and described that as core to Lovable's values, because people should be creating things that matter rather than micromanaging AI.

**February 9, 2026.** Anthropic published the article with the accounts of all four companies.